`protocol: tcp` and `tls: skip` are two choices that the OpenShell Policy Advisor guide (NVIDIA, v0.1.2) tells an agent never to propose. They bypass application-authority inspection and require an administrator to add the rule explicitly. When a client can use OpenShell's explicit proxy but its wire protocol is opaque to L7 inspection, as with `ssh`, `nc` and `git-remote-http`, the agent omits `protocol` and retains default TLS handling.